# Troubleshooting: inconsistent or chatty summaries from Claude

These entries apply to document summarization through the Claude API with the `anthropic` Python SDK, following the Claude Cookbook examples that call `claude-sonnet-5-5`.

**Symptom: each run is laid out differently.**
A prompt that only asks `claude-sonnet-5-5` for bullet points on main ideas and key details defines no standard format, so reruns return summaries without much structure to parse. The problem is more than cosmetic. Such output takes more effort to read, gives no easy way to tell whether something was left out, and is awkward to apply in real work. Showing the model example summaries in the prompt is one way to move toward structured output.

**Symptom: the reply starts with conversational text.**
Put "do not preamble" in the prompt. It narrows the output to the answer you asked for, without the conversational opening. The instruction matters most in a prompt that gives no other instructions.

**Symptom: code cannot tell where the summary starts or ends.**
Pair XML tags with a stop sequence, a string at which generation halts. Request `<summary></summary>` tags around the whole summary and set the closing tag as the stop sequence. The cookbook relies on this pairing throughout its summarization techniques.

```python
prompt = f"""Summarize the following text in bullet points. Focus on the main ideas and key details:
{text}
Do not preamble. Wrap your entire summary in <summary></summary> tags.
"""
response = client.messages.create(
    model="claude-sonnet-5-5",
    max_tokens=8192,
    messages=[{"role": "user", "content": prompt}],
    stop_sequences=["</summary>"],
)
```

Because the summary starts at a known tag, anything ahead of `<summary>` can then be stripped in code.